Changing an existing label through the Zoom Mail API can use either of two methods on `/emails/mailboxes/{email}/labels/{labelId}`: PATCH (`patch_label_in_mailbox`) or PUT (`update_label_in_mailbox`). That path also accepts GET to read the label (`get_label_in_mailbox`) and DELETE to remove it (`delete_label_from_mailbox`). New labels come from a POST to `/emails/mailboxes/{email}/labels` (`create_label_in_mailbox`), where GET lists them (`list_labels_in_mailbox`). In the Zoom plugin's Mail reference these operations form the Labels tag.